**Do and don't: code execution on the Claude API from TypeScript**

The code execution tool runs Claude's code in a sandboxed container on Anthropic's infrastructure. These rules apply to a TypeScript application that consumes its responses and saves its files.

**Do** keep the container when work spans requests. Take `container.id` from a response and pass it to the requests that follow.
**Don't** misjudge what carries over. The state maintained is files, plus Python variables when programmatic tool calling is used, meaning that Claude calls tools from a script running in the container.

**Do** route blocks by type. Claude's explanation arrives as `text`, the action it is taking arrives as `server_tool_use`, and the outcome of a file operation arrives as `text_editor_code_execution_tool_result`.
**Don't** look in the `server_tool_use` block for the outcome of a file edit, since that block describes what Claude is doing.

**Do** allow for encrypted output. A `code_execution_tool_result` block, possible when another tool in the request lists code execution in its `allowed_callers`, can hold an `encrypted_code_execution_result`.
**Don't** read `stdout` from that object, because it provides `encrypted_stdout` instead.

**Do** pass every downloaded filename through `path.basename()` and write into a dedicated output directory. The Python equivalent is `os.path.basename()`.
**Don't** join a raw filename to a path. Skipping the sanitizing step leaves the application open to path traversal attacks.

```typescript
import * as fs from "fs";
import * as path from "path";

const outputDir = "generated";

function writeFile(filename: string, data: Buffer) {
  fs.mkdirSync(outputDir, { recursive: true });
  fs.writeFileSync(path.join(outputDir, path.basename(filename)), data);
}
```